Leading your reply with a sentence of text, skipping one of the client tool calls, or omitting tool results entirely all break the continuation of a Claude API turn where Claude called both an Anthropic-run server tool and your own tools. Such a request never reaches the complaint about the unresolved server call. It fails sooner with the client tool error, which starts "`tool_use` ids were found without `tool_result` blocks immediately after:" and states that each `tool_use` block needs a corresponding `tool_result` block in the next message.